**If `cache_control` goes at the top of my request and I tag nothing else, which part actually ends up cached?**

The last cacheable block in the request. That is how automatic prompt caching works in the Claude API: `cache_control: { type: "ephemeral" }` sits beside `model`, `max_tokens`, `system` and `messages`, and the API picks the block, so none of your content blocks need a marker. In the TypeScript SDK:

```typescript
const response = await client.messages.create({
  model: "claude-opus-5-6",
  max_tokens: 16000,
  cache_control: { type: "ephemeral" },
  system: "You are an expert on this large document...",
  messages: [{ role: "user", content: "Summarize the key points" }],
});
```

This automatic form is the recommended way to cache. If you want a particular block to carry the marker, put `cache_control` on that content block yourself, which is called manual caching.